**`meta` and `attachments`**

`meta` is an arbitrary dict that the report surfaces in the transcript header. `attachments` is a list of items shown alongside the prompt, each shaped as follows:

```
{kind: "image"|"file"|"url", ref, alt?}
```

Either key may be added to, or left off, a `results.jsonl` row, the record of one repetition of one eval case in `/claude-api hillclimb`, the workflow for improving a Claude-powered app round by round.